A business analyst, Tomás, receives the Claude spending CSV from his company's Owner and tries to plot cost by day. He finds no daily rows, sees the same colleague listed more than once, and does not recognize a product called Office Agents.

The file is the spend report exported from usage analytics on Claude Team and Enterprise plans. Each row represents one person's usage of one model, so someone who used several models appears on several rows. Spend is summed across the entire date range selected for the export, which is why there is no day-by-day split. Each row includes the user's email, account UUID, product (such as Chat, Claude Code, Cowork or Office Agents), model and model family. Office Agents aggregates usage from the Claude add-ins for Excel, PowerPoint and Word, so those three add-ins share one product label.